**I assumed Agent Skill workflows only run top to bottom. Can one actually loop back when something turns out wrong at the end?**

It can. A workflow written in `SKILL.md`, the Skill's main instructions file, may finish with a verification step that names an earlier step to return to on failure. Both of Anthropic's example workflows do this in their fifth step. The PDF form filling workflow ends like this:

```markdown
**Step 5: Verify output**

Run: `python scripts/verify_output.py output.pdf`

If verification fails, return to Step 2.
```

Step 2 there is creating the field mapping, so Claude revisits the field values. The research synthesis workflow, which uses no code, closes with "If citations are incomplete, return to Step 3," the step where claims are cross-referenced against the source material. In both cases the instruction gives a specific step number.